**The April 15, 2024 revision of Anthropic's Consumer Terms of Service**

Anthropic changed its Consumer Terms of Service with effect from April 15, 2024. To explain the revision, it published a support article called "Terms of Service Updates" in the Anthropic Privacy Center. The article opened with the company's reason for revisiting such documents: Anthropic said that it reviews its policies and terms to make sure it gives users the highest level of protection and clarity.

Four changes were singled out as the key ones:

1. Enhanced clarity across the terms.
2. A revised definition of the term "Providers".
3. Clearer terms on software updates.
4. Clearer terms on open source software.

The first item concerned how the document reads. Anthropic reorganized the Consumer Terms of Service and simplified them so that people could understand them more easily. Claude, Anthropic's own AI, gave some help with that work. The other three items each addressed a particular subject within the terms: who counts as a Provider, how Anthropic's software may be updated, and how open source software fits in.

A reader should keep in mind what kind of document the Privacy Center article is. It summarizes the key changes of the April 15, 2024 revision, and it is not the terms themselves. Anthropic said as much by encouraging users to read the updated Terms of Service in full.